The colour scale and Summary chart of the claude-api skill's full eval viewer have to convey each metric's direction correctly. Latency, cost and error rate are metrics where lower is better, and the display should read that way. If either element implies that higher is better for such a metric, the reader's first impression of the results is backwards. This is one of the things to inspect in `report.html` before handing it over.